While adding video capture to a Zoom meeting recorder, a junior developer needs to know which headers to put at the top of his file, especially the one for the frame type. The zoom-meeting-sdk-windows skill's raw video example for the Zoom Meeting SDK for Windows opens with these includes:

```cpp
#include <windows.h>
#include <cstdint>
#include <rawdata/zoom_rawdata_api.h>
#include <rawdata/rawdata_renderer_interface.h>
#include <zoom_sdk_raw_data_def.h>  // REQUIRED for YUVRawDataI420
```

Three of them are raw-data headers from the SDK. The skill marks `zoom_sdk_raw_data_def.h` as required for `YUVRawDataI420`, the type that carries each video frame, and its renderer delegate header includes that file too. The first two lines follow the skill's rule on include order: `<windows.h>` must come first and `<cstdint>` second, because the SDK headers use `uint32_t`.